Pointing automation at an `org:admin` federation rule takes no special client code in the Anthropic SDK. In Python, the client is built just as for inference:

```python
client = anthropic.Anthropic()
```

It finds the rule in `ANTHROPIC_FEDERATION_RULE_ID` (`fdrl_...`), the rule's target service account in `ANTHROPIC_SERVICE_ACCOUNT_ID` (`svac_...`), the organization in `ANTHROPIC_ORGANIZATION_ID`, and the JWT through `ANTHROPIC_IDENTITY_TOKEN_FILE` or `ANTHROPIC_IDENTITY_TOKEN`. Explicit constructor arguments are an alternative. Because an API key or auth token would override Workload Identity Federation, run `unset ANTHROPIC_API_KEY ANTHROPIC_AUTH_TOKEN` first.